The settings screen of a comic-script editor has a model dropdown, and beside it a "finish interrupted drafts" toggle that should be enabled only for models that can do it. The developer needs an allowlist.

The toggle maps to Resumable Messages, a Claude Platform beta (header `resumption-2026-10-08`) that continues an unfinished turn with a token. Fourteen models support it:

| Family | Model IDs |
| --- | --- |
| Fable | `claude-fable-5`, `claude-fable-5-1`, `claude-fable-5-2` |
| Mythos | `claude-mythos-5`, `claude-mythos-5-1`, `claude-mythos-5-2` |
| Opus | `claude-opus-4-8`, `claude-opus-5`, `claude-opus-5-5`, `claude-opus-5-6` |
| Sonnet | `claude-sonnet-5`, `claude-sonnet-5-5`, `claude-sonnet-5-6` |
| Haiku | `claude-haiku-5-5` |

Compare the selected ID with this list and enable the toggle on a match. The list has one Haiku model, and `claude-opus-4-8` is its only entry below version 5.